Suppose a developer takes a line that Claude Code wrote and swaps its quote style, adds spaces, or changes upper case to lower case before merging. That line still matches the session in Claude Code analytics. If the developer instead rewrote more than 20% of the line, Claude Code gets no attribution for it. These behaviors are the normalization and rewritten code rules of PR attribution, which feeds the public beta contribution metrics on Team and Enterprise plans.